Ten minutes after shipping a longer prompt, the developer of a trivia game wants to see what it did to token consumption. His old report would have shown the change within roughly half an hour, but the new one shows nothing yet.

He has moved from the legacy Usage and Cost API to the beta Usage and Cost Analytics API (`/v1/organizations/analytics/usage` and `/v1/organizations/analytics/cost`), and the two run on different schedules. On the legacy API, usage typically shows up in about 30 minutes, and cost is daily. The Analytics API usually catches up within 4 hours of the usage itself, though the delay can reach 24 hours.

A before-and-after comparison is therefore best run the next day. Numbers he has already saved can still be revised, and no fixed date makes a month's values final, so he re-fetches past periods instead of treating stored copies as settled.